A meeting pre-join gate, a video session readiness gate and a telemetry or report ingestion backend each pair Zoom Probe SDK diagnostics with another part of the Zoom plugin in Anthropic's knowledge-work-plugins repository. The relevant files are `../meeting-sdk/web/SKILL.md` for the first, `../video-sdk/web/SKILL.md` for the second, and `../rivet-sdk/SKILL.md` plus `../rest-api/SKILL.md` for the third. This chaining list is defined in the plugin's probe-sdk skill.